**A 400 error when `messages` ends with an assistant turn**

When a Claude Messages API request ends with an `assistant` message for Claude to continue and a 400 error comes back, check which model was called. That trailing message is a prefill, and any model outside the group of Claude 4.5 and earlier refuses it. Switching API versions won't help, because acceptance is tied to the model alone. An older model is no guarantee either: once it is retired on your platform, every request to it fails, prefilled or not.